During outages, Elena's on-call engineers copy graphs, error reports and alert details into a channel by hand so that Claude can help them reason about the failure. She would rather have Claude reach the monitoring tools itself.

Claude Tag, which connects Claude to outside services through connectors that an admin sets up, has connection guides for three monitoring services: Datadog, Sentry and PagerDuty. Each has its own guide, named Connect Datadog, Connect Sentry and Connect PagerDuty, and each explains the dedicated account to create, the credential to enter in the connect form, and the **Allowed websites** value, which is the URL to allow.

Elena should create an account for Claude in each tool instead of using her own login, because every member of a channel where the connector applies can use it through Claude.